An aquarium's staffing tool has so far sent plain Claude invitations with a key that holds a single permission. The next version adds a role selector and a team picker, and the developer asks whether the same key is enough.

For a Claude Enterprise organization, `POST /v1/organizations/invites` always needs an Enterprise Admin API key with the `write:members` scope. That alone covers an invite with `role` set to `user` and no groups. The key must additionally carry `write:rbac_groups` in two cases:

- `role` is `managed`.
- `rbac_group_ids`, the optional list of groups assigned on acceptance, is non-empty.

Either condition triggers the requirement on its own, so a `user` invite that names one group needs both scopes. Group assignment demands the second scope because a group can grant the permissions attached to its roles. The aquarium's new version therefore needs a key with `write:members` and `write:rbac_groups`.